An operations engineer at a logistics firm is building a dashboard that counts failed online searches in her company's Claude API application. She wants one column per kind of failure and needs to know how many columns to create.

The answer is six. For the Claude API beta web search tool, the type `BetaWebSearchToolResultErrorCode` lists these result error codes:

- `invalid_tool_input`
- `unavailable`
- `max_uses_exceeded`
- `too_many_requests`
- `query_too_long`
- `request_too_large`

Each code is a string value, so she can use the codes directly as column keys and add one to the matching column whenever a web search result comes back as an error. She copies the spellings exactly, taking care to keep the two size-related names, `query_too_long` and `request_too_large`, as separate columns.